**Context-only hook output types (Claude Agent SDK, Python)**

`PostToolUseFailureHookSpecificOutput`, `NotificationHookSpecificOutput`, `SubagentStartHookSpecificOutput`, `StopHookSpecificOutput` and `SubagentStopHookSpecificOutput` share one minimal layout in the `claude-agent-sdk` package. Each is a `TypedDict` that a hook callback returns under `hookSpecificOutput`, and each has only two fields: a required `hookEventName` naming its event and an optional `additionalContext` string. The `Stop` version shows the pattern.

```python
class StopHookSpecificOutput(TypedDict):
    hookEventName: Literal["Stop"]
    additionalContext: NotRequired[str]
```